If Claude kept asking for another click or screenshot forever, the application would keep calling the Claude API, and the bill could grow in ways nobody planned. A program driving the computer use tool therefore shouldn't rely only on the normal ending, where Claude answers without any tool request because the work is done. It also stops after a set number of rounds. This maximum iteration limit appears as the `max_iterations` parameter, with a default of 10, in Anthropic's simplified Python SDK agent loop.